A retry worker that waits ten minutes after a Claude refusal has waited too long for the discount. The limit is 5 minutes, and two more conditions accompany it: the request has to be the same one that was refused, and its destination has to be a permitted fallback model. These are the rules for redeeming a fallback credit token, the value a refusal returns under the Messages API beta `fallback-credit-2026-07-01`. Meeting them gets the retry billed as if the conversation had started on the fallback model.